**Exit code 0 in Claude Code hooks**

Exit code 0 means success for a Claude Code hook, the deterministic code that runs on an event in the agentic loop. What happens next depends on standard out. If it is JSON, Claude parses it. If it is plain text, most events ignore it. Three events are exceptions: on SessionStart, UserPromptSubmit and UserPromptExpansion, the plain text gets added to context.